**Worked example: creating an Enterprise Admin API key in claude.ai**

Dana is the primary owner of a Claude Enterprise organization. A reporting job needs the Claude Enterprise Analytics API, so she will create an Enterprise Admin API key, the credential that programs use to manage and report on an Enterprise organization.

She begins with the prerequisite. A key with the `read:analytics` scope requires that the organization first get access to the Claude Enterprise Analytics API, so she takes care of that. Had the job needed Compliance API scopes, the matching step would have been enabling the Compliance API.

Next she asks the job's author for the complete list of scopes. A key's scopes can't be extended after creation, so the list has to be right at the start. The answer is `read:analytics` alone.

The creation itself goes as follows:

1. She signs in to claude.ai and opens https://claude.ai/admin-settings/api-access, which is **API** under **Organization settings**.
2. She finds the **Keys** section and clicks **Create key**.
3. She gives the key a name and selects `read:analytics`.
4. She clicks **Create**. Her key needs no further click. One with the `delete:compliance_user_data` scope would also have required **Confirm and create key**.

The page now displays a secret beginning with `sk-ant-api01-`. Dana copies it into the team's secrets manager straight away, since this is the only time the whole value appears.

Because she created the key in claude.ai, it works for her organization only.